**Q: I posted "I migrated the payments service with Claude" in our channel, thinking a big result would win people over to Claude Code. Is that the right kind of post?**

It's the less useful kind. The Claude Code champion kit in the Claude Help Center classes that sentence as a status update, along with "Claude saved me a lot of time this sprint." Both report a finished outcome and give the reader nothing to try.

The most useful posts describe a technique a colleague can reuse tomorrow. Techniques compound as they spread through a team, and status updates do not. For example, you could write that running `/init` generates a `CLAUDE.md` from the repository so the assistant stops re-asking about your conventions. Look back at your migration, pick one technique you used, and post that.